Hannah, a consultant, launches Claude Code with an extra directory from a client's shared drive. At startup she is asked whether she trusts that directory, and she decides she doesn't. She still wants to get on with work in her main project rather than relaunch.

Claude Code 2.1.336 changed this moment. Answering No at the startup `--add-dir` trust prompt, the question shown for a directory added with that flag, now starts the session without that directory in most cases instead of exiting. Hannah answers No, and in most cases the session opens without the client's folder. If she wants to quit at that prompt, Esc still exits. Because the change holds in most cases rather than all, answering No can still end the launch in some situations.